An agent written with the Claude Agent SDK for Python picks up CLAUDE.md, MCP servers and hooks from the user and project Claude Code settings by default. This has been the behavior from claude-agent-sdk 0.2 onward, and it mirrors the interactive CLI. When a run should stay self-contained, without those settings, give `ClaudeAgentOptions` an empty list for the `setting_sources` option:

```python
from claude_agent_sdk import ClaudeAgentOptions

options = ClaudeAgentOptions(setting_sources=[])
```